A product manager at a crafts marketplace is planning an assistant for sellers, and she needs to tell her designer how many kinds of display to draw for the first release.

If the team builds on the anthropics/commerce-agents reference repo, the count of built-ins is four. The merchant agent, which serves the selling side, defines its built-in presentation components in `merchant_agent/enrichment.py` (under `merchant-agent/core/`). A presentation component is a tool that the model calls so that the host renders something. The four are `present_metrics`, `present_digest`, `present_change_preview`, and `present_suggestions`.

The last of these carries the turn's suggestion chips, up to four, and the shopping agent has a built-in of the same name. Should the sellers need a display outside this set, the repo's route is a `PresentationExtension` that stays in the team's own vertical.